Say a Claude Enterprise plan with a finite seat pool has its lowest tier full and a few openings in the next tier up. An invite sent by API takes one of those openings, because it uses the lowest tier with availability, and the caller cannot name a tier. Once all tiers are full, invites return 400 instead of triggering a purchase, until someone adds seats in plan management and retries. This is how the Admin API's `POST /v1/organizations/invites` treats seats.